**Porting Managed Agents code to Ruby: two names gain an underscore**

Anyone moving Claude Managed Agents logic into Ruby meets a naming collision. Ruby ships with `Kernel#system` and `Kernel#send`, and an SDK that used the bare words `system` and `send` would shadow them. Anthropic's Ruby SDK sidesteps this by appending an underscore. The system prompt is therefore passed as `system_:`, as in `system_: "You are a helpful coding assistant."`, and the send method is called as `send_(`. These spellings are the ones to write everywhere in Ruby Managed Agents code.